Suppose a subagent in a Claude Agent SDK application is partway through reviewing files when a rate limit cuts its run short. The parent agent that delegated the work will not be handed the error as though it were the review's outcome. A rate limit is one example of the general rule: an API error that terminates a subagent early never arrives in place of that subagent's result.